`quickstart.py` is the Python program in the Claude API quickstart, launched with `python quickstart.py`. It imports `anthropic`, builds a client by calling `anthropic.Anthropic()` with empty parentheses, and makes one `client.messages.create` call. That call names a model, gives a `max_tokens` value and passes a list holding one user message. The request portion, here with a different question, looks like this:

```python
import anthropic

client = anthropic.Anthropic()

message = client.messages.create(
    model="claude-opus-5-6",
    max_tokens=1000,
    messages=[
        {"role": "user", "content": "Explain what a solar inverter does."}
    ],
)
```

The Anthropic Python SDK finds credentials by itself, from an `ant auth login` sign-in or from `ANTHROPIC_API_KEY`.